The treasurer of a small foundation that supports an open-source project has a thin budget and a board asking for deeper security checks on the code. He needs to know what automated vulnerability scanning from Anthropic would cost and what kind of model would do the work.

Anthropic's OSS Scanner, announced as available on Oct 8, 2026, costs nothing for projects that join. It scans them regularly and in depth, using what Anthropic calls its strongest models, and Claude Mythos is named among them. Two conditions matter for his board memo. The service is opt-in, so the project has to enroll, and it covers eligible open-source projects, with eligibility decided case by case. He should also note that the reports have no human review and can be wrong.